**The chat window looks frozen while a long check runs**

Fatima's coding assistant runs a slow lint check as part of a turn. While it runs, the window shows nothing, and users assume that the app crashed.

Her check is a hook, code attached to a session event. Version 0.3.323 of the Claude Agent SDK for TypeScript added a periodic `tool_progress` heartbeat that is sent while a turn waits on long-running hooks. Its fields describe the hook wait:

- `tool_name` is the hook event.
- `tool_use_id` begins with `hook-`.
- `parent_tool_use_id` may name no tool call.

On 0.3.323 or later, Fatima can spot these messages by the `hook-` prefix and show that the turn is waiting on the event in `tool_name`. Code that looks up a tool call by `parent_tool_use_id` must handle finding none.